`build()` enforces an at-most-one-credential rule in the Anthropic Java SDK v3 (Claude API version `2026-10-21`). The rule covers `apiKey`, `authToken` and `configurationProvider` on the `AnthropicOkHttpClient`, `AnthropicOkHttpClientAsync` and `AnthropicBackend` builders. With two set, it throws an `IllegalStateException` that names them; `null` or an empty `Optional` does not count.

```java
// v2: both were sent. v3: IllegalStateException
AnthropicOkHttpClient.builder().apiKey(apiKey).authToken(authToken).build();

// v3: one credential
AnthropicOkHttpClient.builder().apiKey(apiKey).build();
```